**Q: What is Claude Tag?**

Claude Tag is Anthropic's shared workspace agent. It lets human teams collaborate with agents in shared workspaces like Slack by tagging in Claude. Anthropic Deputy CISO Jason Clinton called it new when he described it in "Zero risk isn't the job: a CISO's guide to agentic AI." There he uses Claude Tag as an example of the system service account end of the agentic identity spectrum. That end covers self-contained, single-purpose, least-privilege identities with no human identity attached, and his other examples are an incident-response agent, a ticket triage agent and an autonomous code reviewer.